Wilson Tsai is Head of Data & AI Engineering at Alter Domus, a private markets fund administrator whose AI platform is built on Claude. In Anthropic's customer case study he explained the company's approach: "We didn't want ten teams building ten different ways to ask an AI a question. Claude gave us one platform we could govern properly and still get out of people's way fast enough that they'd actually use it."